Six engineers at a logistics startup use Claude Code on the same repository, and each keeps private notes on how to explain the project to it. Their lead, Kwame, notices that the newest hire has no such notes and gets worse results. He wants one shared description that arrives with the code.

Kwame should create a `CLAUDE.md` at the root of the repository. `CLAUDE.md` is a markdown file that Claude Code reads automatically at the start of each session, and `<repo-root>/CLAUDE.md` is the main one. Its scope is this project, and it holds the architecture, conventions and commands. Once Kwame commits it to git, the whole team benefits, including the new hire. Claude Code also supports a personal file at `~/.claude/CLAUDE.md` and files in subdirectories, but most teams need only the project-root file.